**Relabeling a pinned model's row in Claude Code**

An administrator on a third-party provider who wants a friendlier `/model` picker row than a raw ID and a description starting `Custom Opus model` can supply their own text, and can declare what the model supports. Each job has a suffix added to the pinning variable's name: `_NAME` for the display name, `_DESCRIPTION` for the description, and `_SUPPORTED_CAPABILITIES` for a comma-separated capability list. They attach to `ANTHROPIC_DEFAULT_SONNET_MODEL`, `ANTHROPIC_DEFAULT_HAIKU_MODEL`, `ANTHROPIC_DEFAULT_FABLE_MODEL`, `ANTHROPIC_CUSTOM_MODEL_OPTION`, and `ANTHROPIC_DEFAULT_OPUS_MODEL`, giving names such as `ANTHROPIC_DEFAULT_OPUS_MODEL_NAME`.